Ten minutes is how long a headless Claude Code session waits for background work before it stops waiting. The limit matters when Anthropic's Code Modernization plugin is scripted with `claude -p`, because the plugin's long steps execute as background workflows. To let fan-out steps such as `harden` and `extract-rules` complete, set `CLAUDE_CODE_PRINT_BG_WAIT_CEILING_MS=0`. When a step reaches its approval gate, resume the session with `--resume` to answer it.